**One 404, two causes, for Claude Academy enrollments**

The 404 returned by `GET /v1/organizations/academy/enrollments` in the Admin API looks identical in two situations, so the response alone won't tell you which applies. Check each one:

1. The key is for a parent organization. Replace it with a key created in claude.ai in the organization whose enrollments you want.
2. The organization has HIPAA readiness enabled. Nothing fixes this case, since the endpoint isn't available to that organization.